**When a new session is the fix**

Starting a new session may be what it takes to restore tools that are absent for an agent on your self-hosted Claude Managed Agents server. Waiting in the existing session might not help if the tools come from an MCP server that couldn't be reached. The reason is that some failed MCP connections are not retried on a self-hosted server.